Someone building a travel-booking assistant on Claude Sonnet 5.5 notices that a conversation sometimes ends abruptly. The model asked for a tool with the wrong capitalization, or sent a parameter under a nearly correct name, and the dispatch code gave up.

Two approaches let the session continue. The first is to accept the call whenever the match is unambiguous. If the only candidate for `bash` is a declared tool named `Bash`, the harness can run it despite the letter case.

The second is to tell the model what went wrong. The harness returns a `tool_result` block, which carries a tool call's outcome back to the model, with `is_error: true`. Its text states the exact name expected for the tool or parameter. Claude Sonnet 5.5 usually corrects the call on its next turn, so the booking can proceed.